**Monitoring note: blind spots around model switches in preserved thinking**

Suppose a team monitors a Claude API router by sampling only the requests where the `model` field changed, and counts 400s with `prefix_mismatch_behavior` set to `"error"`. The aim is to detect history edits that break preserved thinking (replayed `thinking` blocks whose signatures record the producing model and the earlier conversation). That design has a gap, and it may rest on a wrong belief as well.

**The gap: downgrades.** Consider a request that moves to an older model unable to read the existing thinking and also alters earlier content. Its only report is `model_binding_mismatch`, and `"error"` mode raises nothing. The edit is concealed for that single request. It shows on the next Claude Fable 5.1 turn as a normal prefix break: a 400 under `"error"`, or `prefix_binding_mismatch` under `"drop_block"`. A monitor needs to cover all turns of a conversation that involves several models.

**The wrong belief: upgrades start clean.** A model that can read another model's block still checks whether the history in front of it changed. Moving a conversation up does not erase an edit made before the move. On 2026-10-14 this was observed by replaying a Claude Sonnet 5.5 or Claude Haiku 5.5 block to Claude Opus 5.5:

- With the history untouched, the result was `[]`.
- After an edit to the first user message, the block was dropped as `prefix_binding_mismatch`.

**What to change in the monitor.**

1. Record results for each turn, including turns where the model stayed the same.
2. Count `model_binding_mismatch` separately from prefix breaks.
3. When a break appears, look back through earlier requests for the edit, since the failing turn may not be the one that introduced it.